Before handing over his desktop, a freelance developer named Anton wants to know what he will see during the job and what record he will get afterward. His past cleanup attempts left him unsure what had been moved or thrown out.

In a Claude Desktop organizing task, Claude scans the desktop, categorizes each file and creates a folder structure, posting progress updates along the way. It finishes with a summary of what changed. In one sample run, 180+ scattered items became five folders: Screenshots, Photos, Videos, Documents and Projects, each with an item count. The summary also had a "Cleaned up" list, which reported 3 empty junk files removed, 4 empty folders removed, and backup folders consolidated into Documents. Anton should read that list to confirm only real junk went away.